# Upgrade note: what changes for Code Mode at v2.1.327, v2.1.328, and v2.1.329

Code Mode is the experimental, off-by-default Claude Code feature in which Claude writes JavaScript that makes tool calls. Three consecutive versions differ in how prompts and hooks treat that code, so a team planning an update should know where each boundary lies.

**v2.1.327: fewer permission prompts.** In auto mode, a classifier reviews the code Claude writes. Earlier versions could ask you about the calls left in running code as soon as Claude started new code, and they could do so even if the classifier had allowed the new code. Moving to v2.1.327 or later cuts down on those prompts.

**v2.1.328: `UserPromptSubmit` hooks stop seeing code output.** Output that such a hook used to block gets through after the update. The same change removes any check the hook performed on that output, so the order matters: move the check to a `PostToolUse` hook, then update.

**v2.1.329: different handling of a failed `PreToolUse` hook.** Before this version, a hook that failed on a call from code, for instance by not starting, produced the error `the hook failed`. The remedy is to find the failure in the debug log and fix it. On v2.1.329 or later, the error can still appear after you turn off feature-flag fetching partway through a session.

From v2.1.329, a `command` or `http` hook with no `onFailure` value behaves in two ways. If it times out, the call from code is refused. If it fails differently, as with a missing script, the call proceeds to permission checks, with rare exceptions. A team that counted on any hook failure to stop a call should set `"onFailure": "block"`.